**Q: Is there anything worth checking before I spend an afternoon on MCP tunnel setup?**

Yes: find out whether your Model Context Protocol (MCP) server can already be reached from the internet. If it can, skip the tunnel and connect Claude to the server directly, using the Messages API MCP connector, the Claude Managed Agents MCP connector, or a custom connector in claude.ai.

An MCP tunnel gives Claude a path to a private MCP server. It's meant for servers that can't have a public endpoint, or for networks that can't allow inbound traffic from Anthropic's IP addresses. Tunnels also require you to get access first. They're in research preview on Claude Platform, and Claude Enterprise customers ask their Anthropic account team.